If Claude passes over a shell command in Chat or Cowork on Claude for Government while Auto mode is turned off, the command may have been flagged. Starting with release 2026.12.16.1, and on Claude Desktop 19.28495.0 or newer, flagged commands were skipped with Auto mode off as well, because the shell command safety check began running in that case too.